**Three AWS identifiers in an agent's configuration**

Several fields in Claude Managed Agents take AWS identifiers when the service is used through Amazon Bedrock, where it is in beta and AWS operates and bills it. Two of them are Amazon Resource Names (ARNs), and one is an inference profile ID.

*The model.* An agent's `model` field holds the inference profile ID of a Claude model, for example `us.anthropic.claude-sonnet-5-5` in a US region. The prefix, such as `us.`, `eu.` or `global.`, determines where the model runs. It does the job of the inference geo setting, which Amazon Bedrock doesn't offer. Creating an agent also requires an IAM role, named in `execution_identity`.

*The sandbox.* The sandbox is where a session's tools run. Amazon Bedrock has no environments API, so there is no environment object to create through it. The request that creates a session puts the sandbox's ARN in `environment_id`, and the ARN depends on where the tools should run:

| Location | ARN to pass |
| --- | --- |
| Your AWS account | Your AgentCore Runtime, or one of its endpoints |
| Your own machine | Your Amazon Bedrock project's self-hosted environment |

The field's spelling varies by SDK language: `environmentId` in Java, `environmentID` in PHP, and `EnvironmentID` in C# and Go.

*The MCP server.* On Amazon Bedrock, an agent's MCP servers are AgentCore Gateways, and the agent refers to each one by ARN, not by URL. The gateway holds the credentials for its tools and sets the tool names that the agent works with.

The model and the role belong to the agent and are set when it is created, although a session can name another role. The sandbox is chosen for each session.